A two-person startup has an agent printing results to a terminal and now needs a real chat screen for a customer demo. Neither founder wants to work out the wiring between front end and agent from scratch.

Anthropic publishes complete, runnable quickstart applications that pair Claude Managed Agents (beta) with popular chat frameworks. All three live in the `anthropics/claude-quickstarts` GitHub repository:

- `managed-agents/chat-sdk` uses Vercel's Chat SDK for a research analyst in a browser chat.
- `managed-agents/assistant-ui` uses assistant-ui for a spreadsheet analyst.
- `managed-agents/copilot-kit-ag-ui` uses CopilotKit (AG-UI) for a personal finance assistant.

In each one, the framework draws the chat while a managed session, a running agent instance, runs the agent loop server-side. The founders can pick the directory that matches their preferred framework and use the working app as a starting point.